An architect's rendering assistant uses async tools to launch slow image-processing steps. Its developer asks whether one model response could go on firing tool calls after the spending limit is hit.

In Claude Managed Agents (beta, header `managed-agents-2026-04-01`), a session budget caps list cost, the session's running total at public list rates. The platform checks consumed list cost before each model request. In a session with async tools it also checks before each tool call, and new calls do not run once the session has reached the cap.

Work that is already open is the exception. It can keep adding to list cost until it ends, and that includes a call the developer allows while the session is at the cap. The `max_list_cost` for the rendering assistant should leave room for that open work, and anyone approving a call at the cap should expect the total to rise further.